The value `rejected`, read from `programs.efs.status` (`Programs.Efs.Status` in C# and Go) during a platform's scheduled check of a user profile, calls for moving that customer's traffic off Enterprise Frontier Safeguards (EFS). One group is handled differently. If the customer gets zero data retention (ZDR) instead of EFS, the platform follows the rules for stopping ZDR in place of this step.